A language-practice app built on Claude Managed Agents needs to create an empty speech bubble the moment the tutor agent begins replying. The developer currently fakes this with a timer that starts after the learner hits send, and the bubble has no link to the message that eventually lands.

Event deltas (beta) give a real signal. After the connection opts in with `event_deltas[]=agent.message`, the stream emits an `event_start` when a previewed event begins. It carries the type and `id` of the upcoming event:

```json
{
  "type": "event_start",
  "event": {
    "type": "agent.message",
    "id": "sevt_01abc..."
  }
}
```

The app reads `event.type` to decide what to draw and stores `event.id` on the new bubble. Later text fragments and the final buffered `agent.message` refer to that same ID, so the timer can be deleted.